A site reliability engineer for a ticketing company is preparing for a large on-sale weekend. Before traffic arrives, he wants to check that saved copies of the analytics data exist in case something has to be restored, and to see how those copies are set up. The company runs its analytics on ClickHouse Cloud, and the ClickHouse connector for Claude lets users monitor ClickHouse Cloud service backups through natural conversation. Three tools in the connector deal with backups:

- `list_service_backups`
- `get_service_backup_details`
- `get_service_backup_configuration`

With the connector added to Claude, he can ask for the list of a service's backups, ask for the details of one of them, and ask about the service's backup configuration, all in the same conversation.